**What goes at the top level of `.claude/approvals.yml`**

A policy for Claude Approvals, which governs pull request approvals, has to declare its schema version and list its rules. The schema version goes under `version` as `1`, a bare number with no quotes. The rules go under `rules`, in whatever order suits the team. Everything else at the top level can be left out. Values meant for reuse are kept as a map of names to values under `locals`, and the three remaining optional keys are `mode`, `nested`, and `run`.

```yaml
# .claude/approvals.yml
version: 1
mode: observe
rules:
  - purpose: "A change takes two people."
    paths: ["src/**"]
    verdict: { claude: comments, seats: 2 }
```